**We're migrating our agent from a `cloud` environment to `self_hosted`. It calls Notion using a secret stored in a vault as `NOTION_API_KEY`. Will that carry over?**

It won't. That secret is a vault credential of type `environment_variable`, and Claude Managed Agents (beta) does not support this type with self-hosted sandboxes. The reason is how the credential works: the sandbox gets an opaque placeholder, and the real value is substituted into the request on its way out. That substitution requires Anthropic-managed egress. Before you migrate, list the credentials whose `auth` block has `"type": "environment_variable"`, because each one is a dependency that a `self_hosted` environment cannot use.